# Timeline: from CA registration to a running MCP tunnel

The mcp-tunnels plugin's `/create-docker-mcp-tunnel` command takes a user through numbered steps to build an Anthropic MCP tunnel with Docker Compose. After the tunnel has been created and its certificates generated, steps 5 to 9 run in this order.

**Step 5, register the CA.** Only the user can do this, in the Claude Console. On the tunnel detail page they scroll to Certificates → Add certificate and upload `data/ca.crt`, the certificate authority file, or paste its text. Registration flips the status to Active, and before that the agent picker does not list the tunnel. Claude waits for confirmation before continuing.

**Step 6, choose the upstream.** Claude asks whether the user has an MCP server already, in which case they agree on a route subdomain like `wiki`, or wants the sample, which becomes Compose service `hello-mcp` on subdomain `echo`.

**Step 7, configure the proxy.** Claude writes `config/mcp-proxy.yaml` with `listen_addr: ":8080"`, `log_level: info`, `tunnel_domain`, `routes`, and a `tls` block whose `cert_file` is `/data/tls.crt` and whose `key_file` is `/data/tls.key`. The `tunnel_domain` key cannot be skipped, because Anthropic's mcp-proxy removes it from each incoming hostname to get the subdomain it looks up in `routes`.

**Step 8, write the Compose file.** Two images are pinned by digest: `us-docker.pkg.dev/anthropic-public-registry/images/mcp-proxy` and `cloudflare/cloudflared`, the tunnel agent. The proxy starts with `-config /etc/mcp-proxy/config.yaml` and gets its config file and `./data` as read-only mounts.

**Step 9, start and verify.** After `docker compose up -d`, the mcp-proxy log should contain one `route configured` line for each route, and the cloudflared log should contain four `Registered tunnel connection` lines. Startup takes a few seconds, so a log search that comes back empty the first time gets rerun. Troubleshooting begins only if it stays empty.